**Building an example that Claude can follow**

Showing Claude how to respond correctly takes more than pasting sample text into a prompt. A line of introduction announces that an example follows. The tags `<sample_input>` and `<ideal_output>` then mark which part is the input and which is the answer. Inside them goes a specific case that displays the behavior wanted, here a sarcastic tweet that should be labeled negative:

```
Here is an example input with an ideal response
<sample_input>
Oh yeah, I really needed a flight delay tonight! Excellent!
</sample_input>
<ideal_output>
Negative
</ideal_output>
```

Clear introduction, XML tags and concrete example are the three key elements of an example in one-shot or multi-shot prompting.